**Glossary of reporting and data terms for Claude Models on Google Cloud (Anthropic managed)**

Each entry describes the term as it applies to this offering, where Anthropic runs the Claude API and Google Cloud handles access and billing.

**Activity Feed.** Available through the API, and called at the base URL without the workspace.

**Base URL without the workspace.** The address for the workspace, usage, cost, and rate limit endpoints, the Activity Feed, and the Safety Cases API (beta).

**Compliance API setting.** A toggle labeled **Compliance API** in the Claude Console at `platform.claude.com/data-controls/compliance`, applying to the Anthropic organization that setup creates. With it off, activity events go unrecorded, and those events are lost for good.

**Customer-managed encryption keys (CMEK).** Your own Google Cloud KMS key used with the organization. An Anthropic account representative has to turn CMEK on first. You then create, add, verify, and attach the key, opening the Claude Console for the steps done there.

**Rate Limits API.** An API for reading limits.

**Spend limits.** Limits at the organization and workspace level, found in the Claude Console.

**Usage and Cost Analytics API.** A beta API that is available on this offering.

**Usage and Cost API.** The legacy API. This offering provides its usage endpoint and nothing else from it.

**User profiles.** The feature for end-customer attribution.

**Zero data retention (ZDR).** A data handling arrangement that you obtain on request.